**A six-part outline for telling Claude how to execute a skill**

Overview, prerequisites, execution steps, examples, error handling, limitations: this is the hierarchy Anthropic proposes in its guide "How to create Skills." Markdown headers provide structure, options go into bullet points, and examples go into code blocks, so that the text is structured, easy to scan and actionable. The advice applies to the main instructions of a SKILL.md file, the file that defines a custom skill for Claude.